**Q: The call succeeded, so my prompt was cached... wasn't it?**

A: Success proves nothing about caching. The Claude API handles a prompt below the model's minimum cacheable length uncached and returns no error, even with `cache_control` set. Check usage (Python SDK):

```python
client = anthropic.Anthropic()

response = client.messages.create(
    model="claude-opus-5-6",
    max_tokens=1024,
    cache_control={"type": "ephemeral"},
    system="You write short product descriptions.",
    messages=[{"role": "user", "content": "Describe a ceramic mug."}],
)
print(response.usage.model_dump_json())
```

When `cache_creation_input_tokens` and `cache_read_input_tokens` are both 0, the prompt wasn't cached, likely because it's too short. This example is far below the 512-token minimum of Claude Opus 5.6. For a frequently reused prompt that misses only slightly, consider expanding it: cache reads cost much less than uncached input tokens, so the longer version can cost less overall.